**Importing contacts in the TRES Finance plugin**

The TRES Finance plugin for Claude Code, listed in the anthropics/claude-plugins-community GitHub repository, includes a skill called tres-import-contacts. It takes a CSV or XLSX file that maps blockchain addresses to names and loads those mappings into TRES Finance as contacts, meaning entries in the TRES address book.

The skill completes a two-part contacts workflow. In the first part, the user runs the export-3rd-party-contacts skill to obtain a file of addresses that have not yet been identified. The user fills in names and tags, and tres-import-contacts then pushes those labels back into TRES. The file does not have to come from the export skill, since any CSV or XLSX mapping addresses to names is accepted. Two kinds of request fall outside the skill: exporting unidentified addresses, which belongs to the export skill, and viewing or searching the existing address book.

Three columns are expected in the file:

| Contact Name | Contact Address | Contact Tag |
|---|---|---|
| Binance Hot Wallet | 0xABC... | Exchange |
| Vendor X | 0xDEF... | Vendor |

Contact Name holds the label to assign and is required for a row to be imported. Contact Address holds the blockchain address and is also required. Contact Tag is optional and may carry several comma-separated tags, as in `Exchange, Custodian`. Because headers are matched by name without regard to case, the columns may come in any order, and additional columns, such as the "Address details" enrichment columns from the export skill, are ignored.

Communication with TRES happens over GraphQL, and every GraphQL call goes through the `execute` tool of the user-tres-finance MCP server. The workflow opens with a call to `get_viewer`, which takes no arguments, to confirm that the session is active and to note the organization name.